**Which weather questions the sample server can answer**

Before asking her Java developer to set anything up, festival organizer Bronwen wants to know whether Claude for Desktop could tell her both Saturday's wind at the venue and any storm warnings for the state.

The Java weather server from the Model Context Protocol (MCP) tutorial, built on Spring AI, exposes two tools, which are functions the LLM can call with user approval. `getWeatherForecastByLocation` takes a latitude and a longitude. It returns the temperature and its unit, wind speed and direction, and a detailed forecast description. `getAlerts` takes a two-letter US state code such as CA or NY. It returns active alerts with the event type, affected area, severity, description and safety instructions.

Her wind question maps to the first tool and her warning question to the second. The server uses MCP protocol version 2025-11-25, so clients that support only 2026-07-28 cannot connect.